Flashcards in a language-learning app are drawn on screen while Claude Sonnet 5.6 writes them. Testers report uneven animation: the long grammar explanation types itself out, while the list of synonyms and the difficulty label pop in whole.

This is how JSON outputs stream. JSON outputs are the Claude API feature, set with `output_config.format`, that makes a response follow a JSON schema. They arrive one key and value at a time, and a long string usually continues word by word once its first 200 bytes have passed.

Some values can come in a single piece: lists of strings or numbers, such as the synonyms, and strings with `enum`, `const`, `format`, or `pattern`, such as a difficulty label defined with `enum`. On Amazon Bedrock or Claude Models on Google Cloud (Google managed), any long string can also land whole. The card renderer should accept both gradual text and complete values.